**The five-step C++ quick start for the Zoom Video SDK for Windows**

The C++ quick start in the Zoom plugin's `video-sdk/windows` skill has five steps. `CreateZoomVideoSDKObj()` returns an `IZoomVideoSDK*`. That object is then initialized with `initialize(init_params)`, given a delegate (an event listener) with `addListener(myDelegate)`, and asked to join with `joinSession(session_context)`, which returns an `IZoomVideoSDKSession*`. The fifth step runs a Windows message pump, a loop that processes Windows messages so that SDK callbacks work.

```cpp
IZoomVideoSDK* video_sdk_obj = CreateZoomVideoSDKObj();
ZoomVideoSDKErrors err = video_sdk_obj->initialize(init_params);
video_sdk_obj->addListener(myDelegate);
IZoomVideoSDKSession* session = video_sdk_obj->joinSession(session_context);
// 5. run the Windows message pump
```